Article 4 (AI literacy) and Article 17 (quality management) are the two provisions of the EU AI Act compliance framework named for use in drafting an AI usage policy for an organization with an EU regulatory footprint. Beside them stand EDPB guidelines, EU institutions' AI policies, and national DPA guidance on AI from CNIL, DSB, Garante and AEPD. Together these form the EU row in the model policy table of policy-starter, a skill in the ai-governance-legal plugin of Anthropic's claude-for-legal GitHub repository.